**`claude self-hosted-agent-proxy`**

`claude self-hosted-agent-proxy` runs a self-hosted Agent Proxy, a component that adds saved credentials to requests from sessions in a self-hosted environment. It is Linux only and in public beta; use Claude Code v2.1.352 or later. The subcommands are:

- `run` starts the proxy.
- `download` fetches the pinned proxy version.
- `status` shows whether it's ready.
- `doctor` checks its health.

```
claude self-hosted-agent-proxy status
```